Decoding an access token that an Okta service app received through `client_credentials` shows an `iss` claim holding the authorization server's issuer URL. Its shape is `https://<your-domain>.okta.com/oauth2/<auth-server-id>`, and when the built-in default server issued the token, the path is `/oauth2/default`. For Claude API Workload Identity Federation, this custom authorization server address is what Anthropic must be told about. It is registered on the Anthropic federation issuer, in the field named `issuer_url`.